The data extraction checklist in the 3-statement-model skill's SEC filings reference, part of Anthropic's anthropics/financial-services repository, contains two tie-out checks, meaning checks that one figure agrees across statements. Net Income on the income statement must equal the Net Income that the cash flow statement starts from. Cash on the balance sheet must equal the cash flow statement's Ending Cash. Both checks are run for each year of extracted data.